A TRES Finance report that ends in `status: ERROR` with the message "must select exactly one asset class" was given either no asset-class id or more than one. The fix is a single id in `children_Asset_AssetClass_In: [String]`; at most one `children_BelongsTo_In: [String]` value may be added as an option. This rule belongs to the `COST_BASIS_INVENTORY` report, which the tres-report-create skill of the TRES Finance plugin for Claude Code triggers via `transaction` rather than `organizationBalance`.